The `cache-diagnosis-2026-04-07` header was the beta header for cache diagnostics on the Claude API. On September 23, 2026, cache diagnostics left beta, and the header stopped being required. From that date, a Messages request opted in by including the `diagnostics` object in its body. The change did not break older clients: requests that still sent the header worked as before.